A 100x speed advantage over `SetPixel` is what the partner-built Zoom plugin's Video SDK Windows guide claims for its method of converting image formats, YUV to RGB being its example. The C++/CLI code makes a new Bitmap in `Format24bppRgb`, locks its memory using `ImageLockMode::WriteOnly`, and fills in pixels through the pointer taken from `Scan0`. It then releases the lock and hands back the result:

```cpp
bitmap->UnlockBits(data);
return bitmap;
```

This technique is the guide's Pattern 8, built on the `LockBits` method.